# Troubleshooting: Claude Code warns about `CLAUDE_CODE_AUTO_COMPACT_WINDOW`

**Background.** The environment variable `CLAUDE_CODE_AUTO_COMPACT_WINDOW` sets how full the context may get before Claude Code compacts the conversation, and it is meant for scripts and cloud environments. A usable value outranks the `--autocompact` flag, the `/autocompact` command and the `autoCompactWindow` setting. When a warning quotes the variable's value, the session is not using that value as you set it.

**Symptom: `reads as <N> tokens, so Claude Code treats it as the 100k minimum`**

Cause: the value is below 100,000 tokens. A common reason is a missing suffix. The variable takes a plain number literally, so `200` is 200 tokens, although `/autocompact 200` would mean 200,000.

Effect: the session runs with 100,000 tokens or the model's context window, whichever is smaller.

Fix: use `100000` or more, for example `200000`. If `200` was meant as thousands, write `200k`. The `k` (thousands) and `M` (millions) suffixes, as in `200k` or `1M`, work in the variable on Claude Code v2.1.304 or later.

**Symptom: `isn't a usable size, so Claude Code ignores it`**

Effect: the variable plays no part. The window comes from `--autocompact`, `/autocompact` or `autoCompactWindow`, and the default applies if none of them is set.

Fix: supply a number, or remove the variable:

```bash
export CLAUDE_CODE_AUTO_COMPACT_WINDOW=200000
# or
unset CLAUDE_CODE_AUTO_COMPACT_WINDOW
```

**Related symptom: `/autocompact` doesn't save.** With a usable value in the variable, the command reports that the variable overrides it and stores nothing.